**Q: Why would `sessions.retrieve` return 404 or 403 for a session ID that Anthropic's own webhook just sent me?**

A: The webhook fires for every Claude Managed Agents session in the Anthropic workspace, but sessions created under other API keys in that workspace aren't readable by your key. Your handler should catch 404 and 403 on `sessions.retrieve` for that reason. For production, the Slack × Claude Managed Agents quickstart in Anthropic's claude-quickstarts repository advises using a dedicated Anthropic workspace. Every unrelated session costs one `retrieve()` call just to discard it, and a workspace containing only this agent's sessions avoids that cost.